PHP's `toolRunner` method, reached through `$client->beta->messages` in the Claude API SDK, accepts `maxTokens`, `messages`, `model` and `tools` as named arguments and returns a beta runner that executes tool calls automatically. A `foreach` loop yields Claude's messages. Inside each one, a `BetaTextBlock` exposes `text` and a `BetaToolUseBlock` exposes the tool's `name`. `$getWeather` and `$calculateSum` are `BetaRunnableTool` objects.

```php
$runner = $client->beta->messages->toolRunner(
    maxTokens: 1024,
    messages: [['role' => 'user', 'content' => "What's 15 + 27?"]],
    model: Model::CLAUDE_OPUS_5_6,
    tools: [$getWeather, $calculateSum],
);

foreach ($runner as $message) {
    foreach ($message->content as $block) {
        if ($block instanceof BetaTextBlock) {
            echo $block->text, "\n";
        } elseif ($block instanceof BetaToolUseBlock) {
            echo "[Tool call: {$block->name}]\n";
        }
    }
}
```